**The Claude add-in for Microsoft 365 and `inferenceFoundryBaseUrl`**

The Claude add-in for Microsoft 365 does not yet apply `inferenceFoundryBaseUrl`, the key that sends Microsoft Foundry traffic from Claude Desktop on 3P through your own gateway. The add-in keeps calling the Microsoft Foundry resource endpoint directly. If it must also pass through the gateway, that routing is set up separately, following "Route Foundry direct through your own gateway" in the add-in's setup guide.